Model support can block two kinds of edits to a Claude Managed Agents (beta) scheduled deployment. One edit turns async tools on, and the other changes the agent while they are already on. If one of the agent's models doesn't support async tools, the API answers with status 400. The setting that brings on this validation is `async_tools`, when it is or becomes `{"type": "enabled"}`.